A mobile developer is adding video to a fitness app. She has a question about her encoding setup, and she also wants to find documentation and sample SDK code, all from Claude.

The Bitmovin connector for Claude lists tools for both needs. On the encoding side there is one tool:

```
encoding_ask_bitmovin_encoding
```

For documentation there are three, all sharing the `general_docs_` prefix:

```
general_docs_ask_bitmovin_docs
general_docs_fetch_docs_page
general_docs_search_bitmovin_sdk_examples
```

Going by their names, the first documentation tool is for asking about Bitmovin's docs, the second fetches a docs page and the third searches Bitmovin SDK examples. These four names appear in the tool list on the connector's page in the Claude marketplace.